**First stop for OIDC sign-in: the identity provider**

Before editing any server settings, give your self-hosted Claude Managed Agents server an identity inside your OpenID Connect provider. Register it there as an API and pick an identifier, for example `api://cma-server`. Clients then ask the provider for tokens for that API. To let the server recognize the identifier in the `aud` claim of incoming tokens, add it to `audiences` in the provider's entry under `auth.issuers`, as in `audiences: [api://cma-server]`.